**Manual mode shell command review on Claude Platform on AWS**

The Manual mode shell command review is a check that Claude Desktop 19.39161.1 or later requests from its inference provider. In a session in the Claude tab running in **Manual** mode, the app asks the provider, here Claude Platform on AWS, to review Claude's shell commands and the sub-agents that Claude starts. The review happens even where `autoModeEnabled` is `false`, and Claude Desktop offers no setting that turns it off.